Some jobs depend on a tool or service that nothing but your own computer can reach. A thread in a Claude project (Projects is a public beta for Pro, Max, Ultra, Team, and Enterprise plans) runs as a cloud session unless you allow it on your computer. If you want to manage multiple agents locally for that kind of work, running several sessions and keeping track of them on your machine, the Claude Code feature to use is agent view.